A marketing manager at a subscription business spends most of her day drafting plans in Claude. Her company's data work lives in a Hex workspace, and she wants to look at that data without leaving the conversation she is already in. She wonders whether Claude can reach it.

The Claude marketplace has a plugins section, and one of its listings is Hex. According to that listing, the plugin connects Claude to a user's Hex workspace so that the user can get data insights directly in Claude. This matches her need: the workspace is where her team's data work sits, and the plugin links it to the place where she writes.

To set it up, she opens the listing at https://claude.com/marketplace/plugins/hex and selects "Add to Claude", which opens in a new tab.